Folders and applications on a person's own computer are out of reach for Claude on the web and on mobile. When someone's work lives in those local folders and applications, Anthropic suggests beginning with the version of Claude that can reach them. That version is the Claude desktop app, which Anthropic's Claude product overview page lists for three platforms: macOS, Windows and Windows (arm 64).